**Installing a Claude Code plugin without git or npm: possible?**

Yes, starting with Claude Code 2.1.224, which added a plugin source named `archive`. With it, a plugin is installed from a zip file fetched over HTTPS, and neither git nor npm is involved. You can also pin the zip by its SHA-256 hash. That pinning is optional, so the `archive` source works with or without it. If the plugin you want is distributed as a zip at an HTTPS address, `archive` is the source type to use.